**Shortlist of platforms for tracing Claude Managed Agents**

*Need OTel spans for agent turns and tool runs in Managed Agents. Give me the platform list, nothing fancy.*

There are three: the Claude API, Claude Platform on AWS, and Claude Models on Google Cloud (Anthropic managed). Each of them shows Managed Agents as "Available" for OpenTelemetry (OTel), the vendor-neutral tracing standard, and each covers all models. On these platforms a session produces a span (one step in a trace) for every Sessions API request and a turn span for every agent turn. The other four platforms, which are Amazon Bedrock, Amazon Bedrock (bedrock-runtime), Claude Models on Google Cloud (Google managed) and Microsoft Foundry, list OpenTelemetry only for the Messages API.